**Timeline: reading the log of a held self-hosted session**

This walkthrough follows one session on a non-root runner in a Claude Code self-hosted environment (public beta on Team and Enterprise plans; holds need v2.1.311 or later). A *hold* postpones the release of an idle session while the host keeps touching a file. The runner was started like this, with `<writable-dir>` replaced by its base directory:

```bash
claude self-hosted-runner \
  --environment-secret-file /etc/claude/environment-secret \
  --base-dir '<writable-dir>' \
  --release-idle-session-min 30 \
  --hold-idle-file /var/lib/claude-hold/hold-idle \
  --max-hold-min 240
```

Idle sessions are released after 30 minutes, and held ones no later than 4 hours after going idle. Holds work only because the cap of 240 is higher than 30.

- **Startup.** The runner logs a `watchdog config` line. Its `leftover-hold=` entry names the file and the cap, or explains why nothing is held.
- **13:00.** The session's turn ends, leaving a build running. The host touches the file each minute.
- **13:30.** The idle time runs out, and the log shows `idle release held`. Had that message been absent, `leftover-hold=` would be the place to look.
- **15:10.** The build finishes, and the host makes its last `touch`.
- **15:13.** Three minutes have passed without a touch, so the hold ends.
- **By about 15:14.** The log shows `idle release no longer held`, and the runner releases the session.

A build still running at 17:00 would have lost its hold despite a freshly touched file, because `--max-hold-min` runs out then. Raising the cap extends it. Forced releases behave similarly: if `--retire-at`, `--defer-shutdown-max-min`, or `--kill-session-after-min` is set and its limit arrives, the hold ends, and only a later limit holds longer.